Some tool calls on the Claude API never need your application to run anything or return a result. The work happens internally, and the findings show up already incorporated in Claude's reply. Tools of this kind, web search among them, are called server tools. The opposite case, where your code must execute the call and report its output in a `tool_result` block, describes a client tool.